plugin-dev's mcp-integration skill, which covers Model Context Protocol (MCP) servers in Claude Code plugins, includes three reference files for detailed information. `references/server-types.md` is a deep dive on each server type. `references/authentication.md` deals with authentication patterns and OAuth. `references/tool-usage.md` is about using MCP tools in commands and agents. The plugin lives in the GitHub repository anthropics/claude-plugins-official.